**Who wrote this text? How Claude Code 2.1.277 handles incoming content**

An agent session takes in text from the user, from subagents, from scripts and from links. Claude Code 2.1.277, released September 18, 2026, changed how four of these inputs are delivered.

*Subagent results.* A subagent is an agent that works on behalf of the main agent and reports back. Its result began arriving under a header that marks it as subagent output, with the result indented. The purpose is that text inside a subagent's result cannot pass as the session's own instructions.

*Script-built prompts.* Workflow scripts can compute the prompts that they pass to `agent()`. On Bedrock, Vertex and Foundry, the release changed those computed prompts to reach the subagent framed as script-authored text. The safety classifier therefore does not read them as coming from the user.

*Invisible characters.* A prompt can contain Unicode formatting and tag characters that a person cannot see. Claude Code 2.1.277 improved prompt handling to remove them, and it shows the cleaned prompt for review before sending.

*Artifact links.* For a claude.ai artifact link, Claude was changed to read the content with the Artifact tool instead of WebFetch. This holds when the Artifact tool is available.

The first two changes work in opposite directions. One labels what travels up from a subagent to the main agent, and the other labels what travels down from a workflow script to a subagent. The `agent()` framing change was limited to Bedrock, Vertex and Foundry.